**Look at what fills the window first**

Two colleagues each have a Claude API agent whose context keeps growing. Priya's agent audits a code repository, and nearly all its tokens are file reads. Tom's agent coaches writers, and its tokens are long discussion and reasoning.

They need different features. Priya's bloat is re-fetchable tool output, so tool-result clearing (`clear_tool_uses_20250919`) suits her. It swaps old tool results for a placeholder, is cheaper than compaction, and is lossless for her workload because the agent can just call the tool again when it needs a file.

Tom's bloat cannot be fetched again, since no tool call brings back a past conversation or a chain of reasoning. Compaction (`compact_20260112`) is the right fit for him. It distills the context into a summary, so the substance of the dialogue carries forward in compressed form, although verbatim detail is lost.